While diagramming a construction-estimating tool, an engineer gets stuck on one arrow. The Claude workspace writes into the company's own bucket and also uses an encryption key that the company holds. If that second key goes dark while the bucket stays healthy, can Anthropic still read what is stored?

For Sealed Safety Data, one of the data types in the bucket, it can't. On Claude Platform, with customer-owned storage plus a customer-managed key, this data gets two layers. Anthropic first encrypts the content under the customer-managed key, the one attached to the workspace, and then writes it to the bucket. The storage service encrypts the stored object again under the bucket's key.

Once the customer-managed key stops working, Anthropic can't decrypt that content, regardless of the bucket key's state. Transcripts and Safety Cases differ: only the bucket's key encrypts them.